Is in-code creation the best way to provision agents and environments for Claude Managed Agents? Only when provisioning must happen programmatically. Otherwise the recommendation is to describe both in files under version control and let a command-line tool create and update them (the control plane). The Python application then handles just the data plane, meaning it starts sessions with the agent ID it has stored. The command that syncs those files is `ant apply`.